An invoice for Claude in Microsoft Foundry arrives once a month and covers usage that has already happened, while the usage itself is metered each hour in Claude Consumption Units (CCUs). A team that wants to watch its Claude costs or project where they are heading has an Azure service for both tasks, and that service is Cost Management.